The label `events` names the `for stream.Next()` loop in Go code that streams a Claude Managed Agents session through the Anthropic Go SDK (beta). Its job is to give `break` a target. A case inside the `AsAny()` type switch writes `break events`, and control leaves the whole loop rather than just the switch, arriving at the `stream.Err()` check.

```go
events:
for stream.Next() {
    switch stream.Current().AsAny().(type) {
    case anthropic.BetaManagedAgentsSessionStatusTerminatedEvent:
        break events
    }
}
if err := stream.Err(); err != nil {
    panic(err)
}
```